**Text from every level is joined, so one origin isn't enough**

A setting such as `model` traces back to a single source object in a Claude Tag channel response. One setting works differently: the text from each level, whether channel, workspace or organization-wide Slack defaults, is joined together. Its origin is therefore reported as a list, even a list of one like `[{ "type": "slack_default" }]`. That setting is `instructions`, as returned under `sources` by the beta Claude Tag API for Claude Enterprise organizations.